**Q: What does the Google Search Console by PaidSync.ai plugin actually look at?**

Its Claude marketplace listing names four areas. The first is why pages are not on Google. The second is lost traffic, identifying which queries and which pages are losing clicks. The third is pages that earn too few clicks given their rankings, and for these the plugin's skills supply title and description fixes. The fourth is a check of the site's sitemap and robots.txt. The listing presents all four as Google Search Console skills for site owners and SEOs.